The price of a request that uses thinking titles includes all of its thinking tokens. Titles, a beta feature of the Claude Messages API, show only brief status lines about what Claude is working on, yet the charge follows the full thinking and not the visible text. Claude Platform's thinking pricing guidance explains how to measure those tokens.